**After compacting, my trip-planning bot no longer had the budget the user gave early on. Fix?**

*Claude API, on-demand compaction, no customization so far.*

This is the case for writing your own summarization prompt. Compaction on demand (beta, header `compact-2026-09-04`) replaces older turns with a summary that Claude writes on the server, using a default prompt unless you supply one. When the default summary drops something a later turn needs, such as that budget, provide a prompt of your own that asks for it.

Your prompt replaces the default one. It is not added on top. Write it to cover everything the summary should carry, such as destinations, dates and decisions made, along with the detail that went missing.